List Federation Rule Workspaces, the Claude API endpoint at `GET /v1/organizations/federation_rules/{federation_rule_id}/workspaces`, has a strict authentication requirement. Each request needs an OAuth access token that carries the `org:admin` scope. Admin API keys are not accepted here, so an Admin API key cannot stand in for the OAuth token when listing the workspaces where a federation rule is enabled.